**Q: There's a `build-report.mjs` in our repo that a teammate dropped in. It seems handier than the lite builder in the claude-api skill folder. Can my coding agent just run that one?**

It shouldn't. An eval report builder should run only from the extracted claude-api skill directory, never from a `build-report.mjs` found in the project, copied into it, or turned up anywhere else. The builder executes unattended every round under your standing approval, so its location matters. The skill directory sits outside the project, where a write still goes through a permission prompt, whereas a write in the working directory can land silently. If the skill directory lacks the full builder, use `build-report-lite.mjs` from that same directory.